The skills in the cwc-makers plugin, `/m5-onboard` and `/cardputer-buddy`, carry content vendored from the upstream `moremas/build-with-claude` repository; vendored means a copy is included in the plugin itself. The reason is to give Claude the domain knowledge in context without symlinking anything into `~/.claude/skills/`. cwc-makers is Anthropic's Claude Code plugin for onboarding the Code-with-Claude Makers Cardputer kit.